**Linking to an MCP extension specification so the link survives**

A link to a Model Context Protocol (MCP) extension specification on the default branch stops working when the specification changes stage, since the files move to another directory and GitHub offers no redirect for moved paths. Pointing at a tag or a commit avoids the breakage, and the MCP website's extensions page serves as the stable entry point. SEP-3392, created 2026-09-25, accepted this cost when it chose directories over repository names for stages. In return, package names and module paths are spared from renames, and extensions at different stages can share a repository.